Last week Daniel, a team lead, ran a review in Claude Code with a helper limited to a few tools. A colleague has since deleted its definition, and Daniel assumes the old conversation either won't open or will keep its limits.

Neither happens. His session ran a custom agent, the kind started with `--agent` or the `agent` setting. When Claude Code resumes such a session and finds no agent by that name, it continues with the default tools and system prompt, so the agent's tool restrictions are gone. The warning begins:

```text
This session was running agent 'code-reviewer', which is no longer available
```

Daniel should re-create the agent and resume again, or resume with `--agent <name>` naming an existing agent, before relying on any limits. Sessions using `--input-format stream-json` don't show this warning.